Stored file IDs are only useful to Claude messages until the file's expiry passes. Take a PHP job that uploads a file to the Claude Files API with a one-hour lifetime (`expiresInSeconds: 3600`) and saves its ID for a batch of questions run the next morning. Those `$client->messages->create()` calls fail, because each references an expired file. The time to check against is the file's `expiresAt` value, which is `null` for files without an expiry when the Anthropic PHP SDK (0.43.0 or later) sends no beta header.